**I'm new to modeling. Which short-term assets show up on the balance sheet that Claude builds with the initiating-coverage skill?**

You'll find them under the heading Current Assets. In the balance sheet template for Task 2 (Financial Modeling) of the initiating-coverage skill, part of the equity-research plugin in anthropics/financial-services, there are five such lines: Cash & Equivalents, Accounts Receivable, Inventory, Prepaid expenses and Other current assets. They add up to a row called Total Current Assets. Each line runs across every year column of the template, from 2021A to 2029E, so both the actual and the estimated years get the same five-way breakdown.